**Using a Client ID to add Claude to Canvas**

With the Client ID from a saved Claude LTI developer key in hand, a Canvas administrator can add the app for Claude for Education. The "+ App" option is reached through Admin -> Settings -> Apps and "View App Configurations." Choosing "By Client ID" as the Configuration Type lets the administrator enter that ID. After clicking "Install," the course page should be refreshed. This stage is the installation of the Claude LTI app.